The LawY MCP server is the component behind the LawY plugin in the Claude marketplace, a plugin for legal matters and documents. It supports three kinds of action on the documents held within a user's LawY matters: reading them, writing them and moving them. A user carries out all three directly from Claude.